**Confirmed a cyber violation, need the SDK call**

*New to the Python SDK. We investigated Safety Case `rvc_01Hq3Zt8KpWv5NcR2yLbXs7D` and agree it's a cyber violation. How do I report that, and with which key?*

On Claude Platform, use a Console Admin API key with access to the beta Safety Cases API, stored in `ANTHROPIC_ADMIN_KEY`. Build the client with it and call `respond`:

```python
import os
import anthropic

client = anthropic.Anthropic(api_key=os.environ["ANTHROPIC_ADMIN_KEY"])

case = client.beta.compliance.review.cases.respond(
    "rvc_01Hq3Zt8KpWv5NcR2yLbXs7D",
    determination="violation",
    policy_categories=["cyber"],
)

print(case.status.type)
```

The first argument is the Safety Case's ID, and `case.status.type` shows the status of the case that comes back. Run this only when you're sure, since the response closes the Safety Case and can't be changed later. Send it within 7 calendar days of the case's `created_at`.